Conversations from a Claude-powered library catalog helper are logged as plain text with "BOT:" and "USER:" prefixes, and the developer wants to click from a score in the eval report to the matching transcript.

The `/claude-api build-eval` layout expects one trace file per case and repetition, named `traces/<id>_rep<k>.json`. It is a JSON list of turns shaped `{role, content, thinking?, name?, attachments?}`, where a question mark means the field is optional. `role` is one of five values: `system`, `user`, `assistant`, `tool_call` or `tool_result`.

```json
[
  {"role": "system", "content": "You help patrons find books."},
  {"role": "user", "content": "Any novels about lighthouses?"},
  {"role": "assistant", "content": "Try the maritime fiction shelf."}
]
```

If a case has no trace file, the report offers no click-through for it and its behaviour cannot be audited.